In a regulated environment, lighter human review can cause real discomfort. An individual approver bears the risk of one bad change and so hesitates to sign off, whereas leadership bears the bigger risk of letting a system age. One answer is for the directive on review depth to come from the top and be agreed in advance, so that a production bug is a shared responsibility instead of the approver's alone. Anthropic's forward deployed engineers recommend this for the promotion policy, based on their experience, in the September 2026 article "How to prepare for AI-driven code modernization projects."